Filling in the sample KMS key policy for a customer-managed encryption key (CMEK) on Claude Platform on AWS means looking up one identifier for your workspace first. You can get it by API or in the Claude Console. The Get Workspace endpoint returns it as `compartment_id`. In the Console, it sits on the Data retention page beneath **Encryption key** once the workspace is selected in the top dropdown, labeled **Compartment ID**.